**Self-test: Claude Platform OAuth linked billing (beta)**

In linked billing, a connection ties a customer's Claude organization to one of an app's user profiles. Answer each item before reading on.

**1. Does every Claude API request from the app need `user-profiles-billing-2026-10-01`?**
No. That beta header is required only on requests that send `billing_policy`.

**2. An app's Who can link setting shows the developer's organization name followed by "only". Who can link?**
Nobody. Attempts return `access_denied`. On the **Settings** tab, select **Any Claude user** and click **Save changes**.

**3. An app isn't live. A person absent from its Test users list clicks the button that returns to the app. What happens?**
The redirect carries `access_denied`. Add the person as a test user, or publish the app.

**4. An app is live, and a person whose only organization owns it tries to link. What do they see?**
An approval page with no organization to offer, and returning to the app yields `access_denied`. The page is also empty when the person lacks the Admin or Billing role in every Claude organization, when their only organizations are of a kind that can't link, or when the profile sent is linked to an organization that they can't approve for. That last case may return `user_profile_already_linked` instead. Clicking **Cancel** also gives `access_denied`.

**5. `user_profile_already_linked` reports that the user profile already has an active connection. Is unlinking the first step?**
No, because unlinking stops billing that profile's customer, and the person might be in an account that can't approve for the linked organization. Ask whether the customer wants to move. Staying keeps the connection, and an Admin or Billing member of the linked organization gives any needed approval with the same profile. Moving follows the procedure for moving a customer to another organization.